A translation service has an interactive agent that starts long document conversions and keeps chatting while they run. It relies on async tools on the Claude Messages API: each conversion call is answered at once with a `tool_result` whose `status` is `"running"`, and the finished result arrives in a later message. The team now has two ideas, moving the same requests into a nightly bulk job through batch processing, and using compaction on demand in the long chat sessions.

Neither feature combines with this design. Async tools aren't available with batch processing, and they aren't available with compaction on demand. For the nightly job, the team has to choose between batch processing with ordinary tool results and its own loop that calls the Messages API directly with async tools. The chat sessions face a similar choice, since a session that uses async tools has to do without compaction on demand.